How does PHP code get answers out of a Claude API message batch whose `processingStatus` has reached `'ended'`? It passes the batch's ID to the only results method that the Claude PHP SDK provides and loops over the entries. The shorter name that comes to mind, `results()`, is absent from the SDK. The method that exists is `resultsStream()`.

```php
$entries = $client->messages->batches->resultsStream($batch->id);

foreach ($entries as $entry) {
    echo $entry->customID, "\n";
}
```

The `$batch` variable is the value returned earlier by `$client->messages->batches->create()`.